Months ago Lena ran an older copy of Anthropic's road trip planner quickstart, and her shell still holds settings from it. She has now set up a fresh copy and fears it will connect to the old, archived resources.

The lockfile takes priority. Through `src/lib/resources.ts`, the app reads the planner, environment and vault IDs from `claude-lock.json`, which `ant apply` writes beside `package.json` when setup runs it from the quickstart's directory. Variables such as `CLAUDE_AGENT_ID` in `.env`, `.env.local` or the shell count only where the lockfile has no entry. Leftover IDs from her earlier copy therefore cannot point the app at archived resources. The walkthrough still advises deleting those variables to avoid confusion.